**`spinnerTipsOverride` and `spinnerVerbs` after Claude Code 2.1.333**

`spinnerTipsOverride` tips and `spinnerVerbs` are the exceptions to a dependency that Claude Code added in version 2.1.333: they still show even when the related built-in plugins are not running. The features that did become dependent are `/stickers`, `/radio`, the spinner tips and spinner words that ship with Claude Code, example prompts, and the mark in the tab title. Each of those now needs its built-in plugin to be running.